A Claude Messages API response that stops with `stop_reason: "tool_use"` may be asking your application for one browser action or several. Each request arrives as its own `tool_use` block, with the specific action, called a member tool, given in `name`:

```json
{
  "type": "tool_use",
  "id": "toolu_01UvHU5cDyTZ2vXKf5wCkPqR",
  "name": "read_page",
  "toolset_name": "browser",
  "input": { "filter": "interactive" }
}
```

What marks such a block as a call to the browser use tool is the field `"toolset_name": "browser"`.